**Jotform in the Claude Marketplace**

Jotform is one of the plugins listed in the Claude marketplace, where it appears with the tagline "Create forms, surveys, quizzes & analyze submissions." The listing also calls it the Jotform connector. It lets a person create, edit and analyze forms directly inside Claude, without leaving Claude.

The working method is conversational. A user describes the information they want to collect, Jotform generates a complete form from that description, and the user refines the result by continuing to talk with Claude.

Many kinds of form can be made this way. For gathering opinions and data, the listing names surveys, research questionnaires and feedback forms. For testing and review, it names assessments, evaluation forms and quizzes. Application and intake forms, request forms and lead generation forms are also covered, along with registration forms, RSVP forms, appointment booking forms and order forms. The list ends with "and more," so it is open-ended.

Jotform's listing sorts the connector's uses into three groups:

1. **Creating forms with natural language.** One sample prompt reads: "Create a language proficiency quiz with 20 multiple-choice questions and automatic scoring."
2. **Editing existing forms.** These prompts change a form that already exists.
3. **Reviewing and analyzing submissions.** A sample prompt here is: "Summarize the latest customer feedback responses and identify the most common feature requests."